Post-Call Processing is a Claude-powered solution that SK Telecom (SKT) deployed for its customer service operations. According to Anthropic's case study, it automates routine work that follows a call, including summarization, topic classification, to-do list generation, and sentiment analysis. Human oversight of the results is maintained, and the solution streamlines the workflow while ensuring quality.